**Q: If Claude Code's tests pass, the work is correct, right? And do I have to write those tests myself?**

You don't have to write them, since Claude can write tests for you. Giving Claude Code a test suite is worthwhile because it can validate its work against the suite continuously while it codes. Passing tests only mean something if the tests are sound, though. Before you hand validation off to Claude, make sure the suite is a reliable source of truth. Otherwise you risk false positives, where the tests pass even though the code is wrong.